**Anything special to do before upgrading a self-hosted Claude Managed Agents server that uses grants?**

Yes, two things. Workload authorization grants (WAG), a beta feature, let your server sign a short-lived JWT identifying an agent and trade it for an OAuth access token at the authorization server that protects an MCP server. That exchange involves servers that other people run, so an upgrade concerns them too.

Before you upgrade, read the new release's `CHANGELOG.md` and look for changes to grants. Then tell the administrator of each authorization server about those changes. If your agents get tokens from more than one authorization server, every one of those administrators needs to hear from you.